**cookbook-audit: introduction anti-patterns**

The cookbook-audit skill in Anthropic's claude-cookbooks repository names three anti-patterns in a notebook's introduction. The first is leading with machinery, as in "We will build a research agent using the Claude SDK...". The second is the feature dump, which lists SDK methods or tool capabilities. The third is vague learning objectives, such as "Learn about agents" or "Understand the API". In their place the skill prefers problem-first framing with specific, actionable learning objectives.